Producing a PNG of a PDF's first page in Python takes four steps: open the document, pick the page at index 0 (counting starts from zero), render it to a bitmap, and turn that bitmap into a PIL image for saving. Passing `scale=2.0` to the render call raises the resolution, while `rotation=0` leaves the page unrotated. Anthropic's PDF skill reference in the anthropics/skills repository does this with the pypdfium2 library.

```python
import pypdfium2 as pdfium

pdf = pdfium.PdfDocument("document.pdf")
page = pdf[0]
bitmap = page.render(scale=2.0, rotation=0)
img = bitmap.to_pil()
img.save("page_1.png", "PNG")
```